An HR partner for a technology group keeps hearing that new developers spend their whole first week getting their machines to run the code. She wants an engineer's account of shortening that.

Aaron Li, a Staff Engineer at the Japanese financial software company Money Forward, gave one in Anthropic's Claude Code case study. "Claude Code's agentic capability transformed onboarding from frustration to enjoyment," Li said. "What used to take a week now takes a day."

Li also counted a second saving. Money Forward saved "countless hours for existing team members who used to get pulled away from their other work to help someone get their environment running." The change came through an automated system in which a `/onboarding` command guides new members through setup interactively. Li called the difference "profound" from a developer experience perspective.